**I saved the new MCP tunnel token on Docker Compose. Am I done?**

*Replaced `data/connect-token` for our Claude Enterprise MCP tunnel after a leak. I assumed that was the whole job.*

Two steps remain, both run from the install's deployment directory. Recreate the tunnel client:

```bash
docker compose up -d --force-recreate --no-deps tunnel-client
```

Then read its log:

```bash
docker compose logs tunnel-client
```

A good result has two parts: the log shows `relay authenticated`, and it contains no `at capacity` line. If the first is missing or the second is present, look up the cause among the tunnel client errors. Each other host that used the leaked token needs its own new connect token deployed as well.